An IT administrator at a logistics company inherited an organization setup from a colleague who had left. One of the roles had a vague name, and before assigning it to a new hire she wanted to see exactly what it allowed.

The Claude API answers this with the List RBAC Role Permissions endpoint, part of its organization reference for RBAC roles. Its purpose is to list the permissions an RBAC Role grants, which is the question she was asking about that one role.

The request uses the `GET` method, and the role is identified in the path itself:

```
GET /v1/organizations/rbac_roles/{rbac_role_id}/permissions
```

She replaces `{rbac_role_id}` with the ID of the role that she wants to inspect. To compare it with a second role, she sends the same request again with that role's ID in the `rbac_role_id` position.